"It says fixed, but the typo is still there," a newsletter editor complains. The developer checks the logs. The sentence that Claude asked to swap had already been reworded by a colleague, nothing in the file matched, and the Python handler replied "done" anyway.

This product gives `claude-opus-5-5` Claude Platform's text editor tool, `str_replace_based_edit_tool` (type `text_editor_20250728` for Claude 4 and later models). The tool's `str_replace` command needs an exact match for the old text, and the application, which performs the edit, must say when there is none. It does so with a `tool_result` block flagged as an error, inside a `user` message:

```json
{
  "role": "user",
  "content": [
    {
      "type": "tool_result",
      "tool_use_id": "toolu_01A09q90qw90lq917835lq9",
      "content": "Error: No match found for replacement. Please check your text and try again.",
      "is_error": true
    }
  ]
}
```

The `tool_use_id` identifies the `str_replace` call that matched nothing.